# Design Note: An Eval Runner for a Preserved-Thinking Migration

**Context.** Our support agent calls the Claude API with Claude Fable 5.1 and re-renders its system prompt on each request. Claude Fable 5.1 has preserved thinking: the API verifies each replayed `thinking` block against the `system` prompt, `tools` and messages that came before it, so a changed prompt invalidates the earlier reasoning. We already have an eval, which makes the three-arm protocol the way to validate our fixes.

**Decision 1: freeze one input set.** The protocol is an A/B/C experiment covering the current harness, the current harness with `drop_block`, and the fixed harness with `drop_block`. All three arms refer to the same inputs, so we lock the set that produced our existing score.

**Decision 2: schedule two runs.** Arm 1 describes the harness as it stands today and reuses the score we already have. Only Arm 2 and Arm 3 need execution.

**Decision 3: the runner owns `drop_block`.** This setting makes the API drop mismatched thinking blocks instead of returning an error. For the measurement it lives in the eval runner's configuration. It never goes into production code for this purpose.

**Decision 4: store data per response, analyze it per conversation.** During Arm 2, with the harness unchanged, the runner saves `input_transformations` from every response and links those records to the conversation's eval score and token usage.

**Decision 5: one comparison for each traffic class.** The output lists three scores, token usage, and the drop counts from Arm 2 and Arm 3 next to each other. Each class of traffic gets its own comparison.